Nobody on a wind-farm maintenance team can agree how long their fault-diagnosis assistant should deliberate over sensor logs now that it is moving from Claude Fable 5.1 to Claude Fable 5.2. One engineer wants it quick and cheap; another wants it thorough.

The control they are arguing about is the effort parameter. Adaptive thinking is always on in Claude Fable 5.2, and effort sets how deep that thinking goes. The default on Claude Fable 5.2 is `high`.

Measurement settles the argument. Rerunning evals is part of the migration, and the rerun should include an effort sweep, meaning the same test cases scored at several effort levels. The sweep begins at `high`. At `high` and above, Claude Fable 5.2 thinks before almost every reply, so if easy log checks prove too slow or costly, the team can use a lower effort level for those turns.